The release stage of Enterprise Frontier Safeguards (EFS) is beta. Access to it comes under your agreement with Anthropic. Such agreements include the Internal use only terms, the Commercial Terms of Service, and the Service Specific Terms. Customer-owned storage, which places a workspace's data in a bucket in your own cloud account, is part of EFS and carries the same beta status and the same terms.